**Q: Where do I see a customer's traffic after moving them to `bill_to: "user_profile"`, and will it inflate my costs there?**

Look at the User profiles page in the Claude Console (platform.claude.com/customers/user-profiles). After a customer moves from their own API key to Linked billing, part of the Claude Platform OAuth beta, their requests add to **Requests** on their user profile. They add nothing to **Your spend**, which is your own cost for that profile's requests, because the customer pays for them.

A rising request count beside a flat spend figure is therefore expected. The page doesn't display what the customer paid or their rates. Its figures refresh about once an hour, and a request can take a few hours to appear.